# Search-and-replace sheet for a Claude Sonnet 5.6 upgrade

Several incompatibilities with Claude Sonnet 5.6 can be located by searching a repository for a string:

```bash
grep -rnE "computer_20|fine-grained-tool-streaming|text_editor_|undo_edit|code_execution_|output_format" .
```

| Match | Action for Claude Sonnet 5.6 |
|---|---|
| `computer_20251124` or any earlier computer use tool version | Switch to the `computer_toolset_20260801` toolset. Earlier versions return a 400 error. |
| `fine-grained-tool-streaming-2025-05-14` | Remove it from requests that use the toolset, where it causes a 400 error. Put `eager_input_streaming: true` on the user-defined tools that need it. |
| A text editor version other than `text_editor_20250728` | Update it, because no other version is accepted, and name the tool `str_replace_based_edit_tool`. |
| `undo_edit` | Delete the code for this command. |
| An older code execution version | Upgrade to `code_execution_20260521`. |
| `output_format` | Move the value to `output_config.format`. |

Some rows need more than a text swap.

**Computer use.** Remove the old tool's beta header too, then update the request and the agent loop, since Claude Sonnet 5.6 can send several actions in one turn with the toolset. Amazon Bedrock projects on Claude Sonnet 5.5 or Claude Haiku 5.5 are likely to match `computer_20251124`, because those models accept it there and Claude Sonnet 5.6 does not.

**Editor and code execution.** These three rows concern code coming from Claude Sonnet 4.

**Structured outputs.** The deprecated `output_format` row concerns code from Claude Sonnet 4.5 or Claude Haiku 4.5. Without the `structured-outputs-2025-11-13` beta header, the old parameter returns a 400 error. Typed SDKs spell the new field differently: `output_config.format_` in Ruby, `outputConfig.format` in Java and PHP, and `OutputConfig.Format` in C# and Go.